**The `created_at` filter**

`created_at` is an optional object parameter on the Claude Compliance API endpoint `GET /v1/compliance/activities` that filters activities by when they were created. It has four optional fields, each holding an RFC 3339 date-time string:

- `gt`: created after the given time
- `gte`: created at or after the given time
- `lt`: created before the given time
- `lte`: created at or before the given time

The fields ending in `e` include the boundary moment itself, and the other two exclude it.